`stop_reason` and `stop_details.category` together describe a refusal from Claude Opus 5.6 in the Messages API. The first field holds `"refusal"` when the model's safety classifiers have declined the request, and the second gives the refusal category. The category field is spelled differently across SDK languages: `stopDetails.category` in Java and PHP, and `StopDetails.Category` in C# and Go. An application migrating from Claude Opus 5.5 whose code already reads refusals needs no change to that code.